It was the only write that a veterinary clinic chain's tooling made all afternoon: switching members back to the previous version of a scheduling plugin. The answer was still `429`, and the developer opened a bug against the team's request counter.

The counter may be fine. In the Plugins API for Claude Enterprise organizations, exceeding a per-minute rate limit is only one cause of a `429`. An upload, a change to the served version (the version members receive), or a validation can also return `429` with `retry-after` when the service briefly has no capacity for another one. An upload returns `429` in one more case, when the organization has exceeded its content-scan rate.

The client has no need to tell these causes apart. In each case it waits the number of seconds given in `retry-after` and then retries, here by resending `POST /v1/organizations/plugins/{plugin_id}`.